**Unexpected registration calls in the logs**

Wen added support for a newer way of identifying OAuth clients to the authorization server behind his translation agency's remote MCP server. His logs show that Claude still calls the registration endpoint when translators connect.

Two OAuth 2.0 methods are involved. A Client ID Metadata Document (CIMD) is the basis of the `oauth_cimd` authentication type, and Dynamic Client Registration (DCR, RFC 7591) is the basis of `oauth_dcr`. Claude supports both by default for remote MCP servers. Claude normally uses CIMD only when the authorization server metadata advertises both of the required CIMD values, and otherwise it falls back to DCR.

Wen's metadata advertised only one of the two values, which explains the fallback. To get CIMD he must advertise both. If he stays on DCR, his authorization server needs to keep exposing its `registration_endpoint`.